**Q: My understanding is that `root-cause-capa` in claude-for-manufacturing won't run on an NCR that doesn't cite a requirement. Correct?**

Yes. The plugin's contract for the nonconformance report (NCR) states, "An NCR without a cited requirement is not an NCR." The report has to name the specific dimension, spec, standard clause or customer requirement that was violated. This rule is enforced structurally: when the cited requirement is missing, the `root-cause-capa` skill blocks and gives a pointer back to `ncr-writeup`, the skill that emits the report. Of the four questions an NCR must answer (what was found, against which requirement, how many parts, and where they are), the requirement is the one that the contract says it enforces this way.